Marieke runs a small bakery and starts work before dawn, which leaves her little time to scroll through news sites. She already uses Claude and would like to type a question about the day's events there and get an answer drawn from a news outlet.

The NOS connector is listed for that purpose in the Claude marketplace, at claude.com/marketplace/plugins/nos. It is a connector for viewing the latest news. According to its listing, users can stay up to date by asking their news questions in Claude, and the answers are based on "the best of nos.nl."

To set it up, Marieke opens the NOS page in the marketplace and selects "Add to Claude," which opens in a new tab. After that, she puts her news questions to Claude.